**Q: I work in a huge repo, and the `/diff` pane in Claude Code sometimes trails Claude's edits by a few seconds. Is it throttling itself somehow?**

It is. Unlike the built-in panel, the diff mod's pane waits after a slow fetch. A fetch counts as slow when its reads, not counting the hunks, took longer than 150 ms, the delay that already groups refreshes. The next fetch caused by an edit, a command or a moved HEAD then waits as long as those reads took, counted from the end of the fetch and capped at 30 seconds.

Timeouts get a longer pause. After a fetch that read nothing because git timed out, the pane waits at least 10 seconds, doubling with each timeout in a row up to a minute.